**Resuming when the server says the old remote session is gone**

If you resume a Claude Code conversation and the server confirms that its earlier Remote Control session no longer exists, you may find a new session started as a replacement, or you may read `Previous session is unavailable — run /remote-control to start a new one`. Remote Control is what lets a phone or browser continue the local session. In neither outcome does Claude Code show "Couldn't reconnect to your Remote Control session".